**Can the `ant` CLI take path and query parameters from a pipe?**

*Question:* My script builds request values in an earlier step and pipes them along. Can `ant` accept path and query params through standard input, and if so since when?

*Answer:* Yes. Support for passing path and query parameters over stdin (standard input, the stream that a shell pipe feeds) was added to Anthropic's `ant` CLI (anthropics/anthropic-cli) in version 1.5.0, released on 2026-05-04. The addition covered both kinds of parameter: those that form part of the request path and those in the query. A script that pipes these values into `ant` depends on a feature from 1.5.0, so releases 1.0.0 through 1.4.0 come before it.